**Q: I'd love to forward the regulatory update to my team without copying it out of the chat. Does the claude-for-legal plugin save it anywhere?**

It often does. The reg-feed-watcher skill in Anthropic's claude-for-legal regulatory-legal plugin puts its digest in the chat by default, and it also writes a shareable Markdown file whenever the output contains one or more items above the FYI tier. The exception is when your `~/.claude/plugins/config/claude-for-legal/regulatory-legal/CLAUDE.md` explicitly sets `Digest output → chat only`. The file is written to the `Digest output path` in that CLAUDE.md. If no path is set, the default is `~/regulatory-legal-digests/reg-digest-YYYY-MM-DD.md`.